Where you are working decides which Claude Code plugin command to use. Within a running Claude Code session, the commands are `/plugin` and `/reload-plugins`. For a script, or for a shell prompt outside a session, plugins can be installed and managed without opening the `/plugin` panel at all. The command for that case is `claude plugin <subcommand>`, which also answers to the alias `claude plugins`.

```bash
claude plugin init my-helper
```